**The `"ship": "off"` entry under `skillOverrides`**

`"ship": "off"` under `skillOverrides` in Claude Code settings is an example of an entry that turns off your own custom command, since the built-in `/ship` goes by `ship-local` in settings. To keep a custom `/ship` or `/steward` under its current name, remove any entry of this kind first. After that, turn off the built-in command and restart Claude Code.

The entry to remove looks like this:

```json
{
  "skillOverrides": {
    "ship": "off"
  }
}
```